**"Cloud code execution and file creation" and "Skills" toggles**

"Cloud code execution and file creation" and "Skills" are two toggles on the "Policy" tab of Organization settings > Plugins & skills in Claude. On Team and Enterprise plans, an owner must confirm that both are on before provisioning skills for the organization. The first toggle matters because skills need code execution to function: with code execution disabled, skills are unavailable.